# Questions about webhook-driven tool workers and async tools

These answers cover Claude Managed Agents (beta, header `managed-agents-2026-04-01`) sessions with async tools, where the agent continues working while its tool calls run. Async tools need a model that supports them and are fixed when the session is created.

**Our worker sleeps until a webhook announces a tool call. Is that still enough?**
No. The session remains `running` while other work goes on, so a webhook for a given call might never be sent. Hold an event stream open, or extend your event listing to sessions in the `running` state.

**Can we keep using `session.status_idle` as the list of calls to execute?**
Switch to each call's own event, such as `agent.custom_tool_use`. An idle event might never arrive, and when several do arrive, the same call can be in more than one of them. Track what you have started so that no call executes a second time.

**The worker restarts during releases. Can it resume from the newest event?**
It can't skip the gap. The agent may have made calls while the worker was gone, and those calls need answers from you. Record each call's ID before starting it, and its result before sending it, in storage that outlives the process.

**Another service creates the sessions. How does the worker know which behavior applies?**
Read `async_tools` on the session response (`asyncTools` in Java and PHP, `AsyncTools` in C# and Go) and choose the answering logic from it. In the Python SDK, a session created with the feature on reports it like this:

```python
print(session.id, session.async_tools.type)  # sesn_01... enabled
```

Write that check so that an unfamiliar `type`, or a field in `async_tools` that the worker has never seen, doesn't break it.